**Decision guide: which exit code an Agent Proxy request hook should return**

The request hook of the self-hosted Agent Proxy (the `request` executable that sees a request before Anthropic checks it) communicates through its exit code.

| Goal | Exit code | Result |
|---|---|---|
| Let the request continue | 0 | Anthropic checks it; standard output is ignored, and unread input is fine |
| Refuse it | 2 | 403 with standard error as the body, empty if nothing was written; standard output is ignored |
| Reply on the server's behalf | 3 | Standard output is sent as the whole response |
| Stop on an internal error | any other, such as 1 | 503, with no fallback to Anthropic's check |

**Choose 3 only with a full response ready.** The proxy relays the bytes unchanged, adds nothing, verifies only that there is some output, and closes the connection afterwards.

```sh
printf 'HTTP/1.1 200 OK\r\nContent-Length: 3\r\n\r\nok\n' || exit 1
exit 3
```

Exit 3 with empty output yields a 503. So does a signal, and so does overrunning the timeout, when the proxy kills the hook's process group.

**Choose 2 for ambiguous queries.** Servers read some queries differently. If a rule looks at the query, refuse one containing a raw `#` or `;`, a byte above `0x7F`, or a broken percent escape, and do that before parsing. If a rule looks at one parameter, refuse a query in which it appears more than once.

**No code rewrites a request.** Adding credentials, editing headers and changing the destination are all outside what a hook's answer can do.